**Q: What is Claude for Microsoft 365? Is it four separate assistants or one?**

Claude for Microsoft 365 is Anthropic's product that puts Claude inside four apps: Excel, PowerPoint, Word, and Outlook. The per-app pieces are named Claude for Excel, Claude for PowerPoint, Claude for Word, and Claude for Outlook, but they share one conversation. Context carries from Outlook to Word to Excel to PowerPoint, so work that starts in an inbox can end in a slide deck with the earlier steps remembered. Anthropic describes the effect this way: "Change one thing, and every open file catches up." That statement is about files that are open.